Background for a customer reply can sit in several places. Earlier correspondence, previously shared commitments or timelines and the thread's tone are found under the placeholder `~~email`. Internal discussions, the handling of similar situations and guidance from product, engineering or leadership fall under `~~chat`. Official documentation, policy or process documentation and roadmap information, provided it is shareable, fall under `~~knowledge base`. Each placeholder stands for a kind of tool, and Claude is directed to gather from those available during the research step of /draft-response, a skill in Anthropic's customer-support plugin.